To create, fetch, change or remove a Zoom Phone call pickup group, an app needs a different granular OAuth scope for each operation. Creation, which the API calls adding a group call pickup object, needs `phone:write:call_pickup_group`. Fetching one group by its ID needs `phone:read:call_pickup_group`, changing its information needs `phone:update:call_pickup_group`, and removal needs `phone:delete:call_pickup_group`. Each string is completed with `:admin` or `:master`. According to the granular scopes reference in the partner-built Zoom plugin (anthropics/knowledge-work-plugins), all four operations share the resource `call_pickup_group`.